At the end of the month, Adaeze, who does the books for her husband's vintage camera shop on Etsy, opens the statement and finds line after line of charges she does not recognize. She wants to know what each one is and how much went to each kind.

The Product Pricing for Etsy plugin in the Claude marketplace has a skill for this, `explain-etsy-bill`. It works on an Etsy payment account or a monthly statement and does three jobs: it explains the fees and charges, adds them up by type, and shows what is left. The plugin's listing says to use it when a seller asks why Etsy charged them or what a fee line means. Both describe Adaeze's problem, so she can bring her questions about the statement to Claude with the plugin added.